# Three Claude Code plugin layouts compared

The plugin-structure skill, part of the plugin-dev plugin in Anthropic's claude-plugins-official repository, describes three common layouts for a Claude Code plugin: minimal, full-featured and skill-focused. All three include the manifest, the JSON file at `.claude-plugin/plugin.json` that defines the plugin's metadata and configuration. They differ in which components sit beside it.

| Layout | What it provides | Contents besides the manifest |
|---|---|---|
| Minimal | A single command with no dependencies | One command file, `commands/hello.md` in the example |
| Full-featured | All component types | `commands/`, `agents/`, `skills/`, `hooks/`, `.mcp.json`, `scripts/` |
| Skill-focused | Only skills | `skills/`, with one subdirectory per skill |

**Minimal.** The manifest in this layout holds just the `name` field. The only other file is the one Markdown command inside `commands/`.

**Full-featured.** Each entry has a separate job:

- `commands/` holds user-facing commands.
- `agents/` holds specialized subagents.
- `skills/` holds auto-activating skills.
- `hooks/` holds event handlers, as a `hooks.json` file and a `scripts/` folder.
- `.mcp.json` covers external integrations.
- `scripts/` holds shared utilities.

Two folders in this layout are named `scripts/`. One is inside `hooks/`, and the other is at the plugin root.

**Skill-focused.** This plugin has no commands, agents, hooks or MCP configuration. Every subdirectory of `skills/` contains its own `SKILL.md`. The example in the plugin-structure skill has two of them, at `skills/skill-one/SKILL.md` and `skills/skill-two/SKILL.md`.